Linked billing (beta) in Tessera AI gives a customer two ways to pay Anthropic for Claude usage in the product: an existing Anthropic commitment or pay as you go. Some credits can't be used. It is open to customers whose Claude Platform organization Anthropic bills directly. Any subscription that Tessera AI itself charges is not part of this arrangement and is billed separately.